`cancel_async_message` is a control subtype in the Claude Agent SDK for TypeScript, added in version 0.2.76. It drops a user message that is waiting in the queue, and it identifies that message by its UUID. The subtype applies before execution, so its target is a queued user message that has not yet started to run.